**What if I make a typo in the IP ranges and shut out everyone, myself included? Is there an escape hatch for whoever runs the organization?**

There is, but it's optional. IP allowlisting (beta) makes no exception for rank: organization admins, and owners in Claude Enterprise, are blocked from a disallowed address just as other people are. Blocked people see a page titled **Your current network can’t access this organization**; in Claude Enterprise it appears on the web and in the desktop apps.

You can give admins (or Enterprise owners) a way back in to avoid lockout, and Anthropic recommends selecting that checkbox when you save the list. It is narrow by design of the feature: from outside the list they can reach the allowlist settings and nothing else.